The Model Context Protocol (MCP) is a communication layer between Claude and the outside information and actions that an application wants Claude to use. It supplies Claude with two things: context and tools, meaning functions that Claude can call to accomplish tasks. MCP delivers them without making the developer write a large amount of tedious integration code, because specialized MCP Servers handle that heavy lifting.